To get Claude signing in to a website again after its stored password has passed the 90-day limit, type the password the next time Claude attempts to sign in there. Check the permission mode afterward: a login that used to let Claude sign in without asking may need "Always allow" switched back on. This is how you recover from password expiry in Claude's saved logins, a beta feature that is gradually becoming available in the US for Pro, Max, and Ultra plans.